**Overheard at planning: two engineers pick an API for parallel tool calls**

*Ines:* We want Claude to call several tools in one response. Does that parallel tool use limit where we can deploy?

*Tomas:* Through the Messages API it doesn't narrow much. The status is Available for all models on the Claude API, Claude Platform on AWS, Amazon Bedrock, Amazon Bedrock (bedrock-runtime), Microsoft Foundry, and both the Anthropic managed and the Google managed versions of Claude Models on Google Cloud.

*Ines:* What if we build on Managed Agents?

*Tomas:* There it is in beta, also for all models, and it is listed on three platforms: the Claude API, Claude Platform on AWS, and Claude Models on Google Cloud (Anthropic managed).

*Ines:* One team deploys on Microsoft Foundry.

*Tomas:* Foundry's availability entry for parallel tool use shows only the Messages API. The same goes for Amazon Bedrock, Amazon Bedrock (bedrock-runtime), and Claude Models on Google Cloud (Google managed).

*Ines:* Can we switch the behavior off for a workflow that needs single steps?

*Tomas:* Only in the Messages API. It starts enabled, and you turn it off inside `tool_choice`, which in the Python SDK looks like this:

```python
tool_choice={"type": "auto", "disable_parallel_tool_use": True}
```

The flag is not a top-level request parameter. With type `auto`, Claude calls at most one tool per response and may still answer in plain text.

*Ines:* And in Managed Agents?

*Tomas:* Parallel tool use is always on, so the single-step workflow belongs on the Messages API.